A freelance developer has been asked to add video calls to a tutoring website. She knows the client wants Zoom involved, but she has no idea which of Zoom's many developer products fits, and she wonders where Claude should begin when she describes the job.

The partner-built Zoom plugin for Claude, kept in the anthropics/knowledge-work-plugins GitHub repository, covers this in a reference file titled "Interview Answer: Routing with zoom-general". Its opening instruction is to use the `zoom-general` skill "as the triage layer, then route implementation to specialized skills." Triage here means sorting a request before anyone builds anything. The general skill works out what kind of request it is, and the implementation goes to narrower skills such as `zoom-oauth`, `zoom-rest-api` or `zoom-meeting-sdk`. Her tutoring question therefore starts in `zoom-general` and then passes to whichever specialized skills match it.